Claude Projects, in the new version that entered beta on Team and Enterprise plans on November 30, 2026, starts from a single conversation. The user sends Claude related work there. Claude then splits that work into threads, runs the threads in parallel, and tells the user what needs their input. Anthropic's changelog illustrates this with Claude replying to one launch ask by starting three threads in a project.